# Troubleshooting: programs that launch or host Claude Code

These entries are for cases where another program, such as a wrapper tool, a service manager or Claude Desktop, starts Claude Code.

**The exit hint shows a resume command that isn't my tool's.**
Claude Code 2.1.323 (November 12, 2026) added `CLAUDE_CODE_RESUME_HINT_COMMAND`. A program that starts Claude Code can set this variable so that the hint shown on exit names the program's own resume command.

**The host ends a turn as hung while a hook is still working.**
Release 2.1.323 added a progress heartbeat, sent every 30 seconds while hooks run long in `claude -p` and SDK sessions. Its purpose is to keep a host such as Claude Desktop from ending the turn as hung. The host has to include that Claude Code version before it benefits.

**`CLAUDE_CODE_AUTO_MODE_MODEL` is in managed settings, but Claude Desktop ignores it.**
Support for this variable in managed settings was added in 2.1.323 for Claude Desktop sessions on third-party providers. It takes effect only once Claude Desktop includes that version, so a Desktop build that doesn't include it yet will show no change.

**My service manager needs a signal to restart `claude remote-control`.**
Claude Code 2.1.325 (November 13, 2026) changed the command's exit statuses so that a service manager can start it again:

| Situation | Exit status |
|---|---|
| It stops by itself | 4 |
| A single-session run stops by itself | 0, as before |
| It can't register | 69 |

Confirm the installed version with `claude --version` before you rely on statuses 4 and 69.